**Problem set with solutions: streaming turns in the Claude TypeScript tool runner**

All problems use the beta tool runner, `client.beta.messages.toolRunner({...})`, with `stream: true`. After each turn the program calls `finalMessage()` and reads `stop_reason`, the field that states why the turn ended.

**1.** A `betaZodTool` tool expects a numeric `quantity`, and the streamed input holds a string. What stops it?
*Solution.* The parser may not, since it is tolerant and can admit missing or mistyped fields. Validation against the Zod schema catches the input before `run` is called.

**2.** Two turns end on `max_tokens`. One contains only text and the other contains a `tool_use` block. Are they handled alike?
*Solution.* No. The truncated text answer is just returned. The turn with the tool call must be stopped so that no tool executes on incomplete input.

**3.** A project uses an `@anthropic-ai/sdk` release older than 0.121.0 and never reads `stop_reason`. What is the risk?
*Solution.* Those releases run a turn's tools even when the stop reason is neither `tool_use` nor `pause_turn`, so each turn needs the check.

**4.** What does the runner do with `pause_turn` from 0.121.0?
*Solution.* It resumes the paused turn on its own.

**5.** A turn reports `refusal`, and in another run a turn reports `schema_enforcement_failed`. Should the loop continue?
*Solution.* Each value should end it.

**6.** The `for await` loop rejects on unparseable tool JSON. How is the turn retried?
*Solution.* Wrap the loop in `try`/`catch`, rethrow API errors, and otherwise build a replacement runner, stopping after a set number of consecutive failures:

```typescript
runner = client.beta.messages.toolRunner({ ...runner.params });
```